**Under what circumstances does a Managed Agents deployment pause itself? I'm writing the runbook entry.**

A scheduled deployment pauses automatically when a scheduled run fails with a non-recoverable error: a subagent that has been archived, or an environment that is archived or missing. The `deployment.paused` webhook fires at that point. Recoverable failures, rate limits included, do not trigger an automatic pause.

Your runbook should also note that `deployment.paused` is the same event you get when someone requests a pause, so the event type alone does not separate an intentional pause from a broken dependency. For a scheduled run that created no session, fetch the deployment run named in `deployment_run.failed` and read `error.type` and `error.message`. Once the deployment is unpaused, `deployment.unpaused` fires and the schedule resumes.